**Q: `@docs/review-rules.md` in my root `REVIEW.md` does nothing. Why?**

The location is the problem. Claude Code's Code Review includes files that sit at the repository root, beside `REVIEW.md`, and a path into a subdirectory such as `@docs/review-rules.md` isn't included. Move the file up and change the line to `@review-rules.md`:

```text
your-repo/
├── REVIEW.md
└── review-rules.md
```

One exception exists: a skill file, written as `@.claude/skills/<folder>/SKILL.md`, can be included from its subdirectory. After moving the file, merge it into the branch that `REVIEW.md` is read from. That branch must be protected, because Code Review replaces `@` lines with file contents only when `REVIEW.md` comes from a protected branch.